If your model gateway uses `bedrock-invoke` or `vertex-raw-predict`, a self-hosted Claude Managed Agents server does not send streamed calls by default; only `anthropic-messages` starts with streaming on. Once streaming is on, the server derives the streamed address from the configured URL. It adds `-with-response-stream` to a `bedrock-invoke` URL, and it swaps `:rawPredict` for `:streamRawPredict` in a `vertex-raw-predict` URL. Leave `:rawPredict` in `inference.gateway.url` either way. To get replies while the model is producing them, set `inference.gateway.streaming` (`CMA_INFERENCE__GATEWAY__STREAMING`) to `true` under the `gateway` provider.